**Decision Guide: Start Hill-Climbing a Claude App, or Fix the Eval First?**

An eval that runs is not automatically one that can be trusted. Before hill-climbing a Claude-powered app (repeatedly changing it and re-running a fixed eval), use these questions to decide whether round 1 can begin.

**Is the noise small enough?** Lay out three baseline numbers: the noise floor on the target metric, the headroom (ceiling minus baseline), and the smallest improvement the team would act on. If the noise floor is larger than either of the other two, do not start. Even excellent changes cannot show a real in-scope win. Add reps, add cases, or switch to a finer-grained metric first.

**Has the mechanism been probed?** Scores often hinge on a memory store the agent writes to, a tool it should call, or a file it should read. If no one has tested it end to end, do so once: write a value and read it back along the eval's own path, or look for the tool in the agent's tool list.

**Does the mechanism appear useless?** Inspect the wiring first. "The model can't do this" is a conclusion to reach only afterward.

**Do the low grades hold up?** Take a few of the lowest-scoring baseline cases and compare the model's output, the judge's reasoning and the expected value. If the rubric or ground truth is wrong, iterating would pursue harness fixes for a measurement error. Correct it, then re-grade the baseline in place by re-running the judge on the stored transcripts, with no new model run.

**Does any number look too good?** Treat it as a measurement bug until it is cross-checked by hand, and schedule that cross-check as a regular step.